**Is Pydantic a hard dependency for defining tools with the Claude SDK tool runner? Same question for Zod on the Node side.**

Neither is needed. The tool runner (beta) is the SDK helper that calls the Claude API, executes your tool functions and feeds the results back until Claude stops calling tools. In Python, `@beta_tool` accepts raw JSON Schema, and in TypeScript `betaTool()` does the same. A schema like this is enough:

```json
{
  "type": "object",
  "properties": {
    "location": { "type": "string", "description": "City and state" }
  },
  "required": ["location"]
}
```

The other SDKs with a runner (Java, Go, Ruby, PHP and C#) use plain structs, maps or classes. Avoiding a validation library is therefore no reason to drop to a hand-written loop.